**Is it true that people outside creative writing, such as academics, also said Lex helped them?**

Yes, according to Anthropic's case study on Lex, the AI-powered writing platform that uses Claude. It describes a diverse user base ranging from business professionals to academics to creative writers, and says users consistently reported three gains: increased confidence, increased productivity and greater willingness to tackle challenging writing projects. These are reports from users as relayed in the case study. The case study's numeric results concern the business, including 25,000 signups within 24 hours of launch and a 20-30% drop in monthly churn.